A branch that was never pushed, or that was deleted after a merge, can fail a Claude Code session on a self-hosted runner, and retries keep failing until the branch is back. Look it up on the git host using the exact name shown, then push it or restore it from its pull request. Afterward, message the session again or begin a fresh one from a branch that has been pushed. The error reads `couldn't be found in the remote repository` or `couldn't find remote ref`; before v2.1.314 it read `no longer exists on the remote`. Self-hosted environments are a Team and Enterprise public beta.